Ten seconds of silence means the agent has finished, according to a timer in a wedding planner's seating-chart tool. The guess fails whenever the agent is quiet because it wants a decision from the app.

Claude Managed Agents reports the difference itself. When a session goes idle, the event stream delivers a session-idle event with a stop reason, and the Anthropic Java SDK offers a check on it:

```java
if (event.isSessionStatusIdle()) {
    if (!event.asSessionStatusIdle().stopReason().isRequiresAction()) break;
}
```

A result of `true` from `isRequiresAction()` means the stop reason is `requires_action`: the session is waiting on the client, so the loop keeps streaming. A result of `false` means the loop can `break`. The seating-chart tool drops its timer and places this test in the loop that reads events from `client.beta().sessions().events().streamStreaming(session.id())`. Paused tool calls themselves are answered at their own tool-use events.